The Commit Guidelines for the Computer Use Demo, a quickstart in Anthropic's `anthropics/claude-quickstarts` repository, state that all commits "MUST be signed", using this command:

```bash
git commit -S
```

Commit messages should be clear and descriptive. They are written in present tense, so "Add feature" is correct and "Added feature" is not, and they reference issue numbers when applicable.